Devi leads a platform team and must decide which optional add-ons to the Model Context Protocol (MCP) her engineers may build on. She has been judging maturity by gut feeling and wants a firmer signal.

The MCP extension lifecycle gives her one. Every MCP extension, an optional addition that defines capabilities beyond the core protocol, sits at one of three stages: Experimental, Beta or Stable. An extension may later be promoted into the core specification. The stage decides which changes are allowed, who approves them, and what implementers can expect. At all three stages the Extension Maintainer approves changes. The full rules are in SEP-3392: Extension Lifecycle. Devi can set her team policy by stage, checking each extension's stage before anyone depends on it.